A request for an action during an incident does not take effect the moment it is typed in Slack. Suppose a responder posts:

```
@Claude roll it back
```

What follows is a restatement of the action, and then a wait until the responder confirms it. This restate-and-confirm handling of action requests belongs to `incident-investigate`, one of the skills in the claude-tag-oncall plugin.